**Q: `Blocked by auto mode` prompt in Claude Code. Key for allowing it just this time?**

Ctrl+X O. It triggers `permissionPrompt:allowBlockedOnce`, which chooses the `allow once` option for the command the prompt shows. You need Claude Code v2.1.345 or later. Don't confuse it with Ctrl+X Y (`permissionPrompt:allowBlocked`), which chooses `always allow` or `allow for this session` when the prompt offers one of those.

A custom key has to go in the `PermissionPrompt` context of `~/.claude/keybindings.json`, and the first key must carry Ctrl or Alt:

```json
{
  "bindings": [
    {
      "context": "PermissionPrompt",
      "bindings": {
        "ctrl+y": "permissionPrompt:allowBlockedOnce"
      }
    }
  ]
}
```